**Attached user profiles in Create Workspace and Update Workspace**

Create Workspace and Update Workspace on Claude Platform both take a `user_profile_id`, which attaches a user profile (the `uprof_` record for one end customer) to the workspace. From then on, the attachment acts as a requirement on inference. Each inference request that goes through the workspace has to carry the ID of that same user profile. A request naming some other profile is rejected by the API, and so is one that names none.